**How far a chat deletion reaches**

Messages, the files attached to them, and the chat's place in list responses all go when a Claude Enterprise organization deletes a chat through the Compliance API, and none of it can be brought back. The reach extends one level into the cloud for chats in the unified Claude experience: sessions started for the chat are deleted, while any session launched by one of those sessions is left in place. The endpoint with this behavior is Delete chat.